**Final assistant turn: the rule in each thinking mode**

Extended thinking, the Claude API mode set by `thinking.type` of `"enabled"` plus `budget_tokens`, places a structural requirement on the conversation: the final assistant turn must start with a thinking block. Adaptive thinking, set by the type `"adaptive"`, has no such requirement. Under that mode, the final assistant turn can begin with any block, whether a thinking block or another type such as text.